**Before turning off self-registration**

Rafael runs a Claude connector for a fleet-maintenance tool. Anthropic now holds his listing's client secret, so he wants to switch off the endpoint where clients register themselves.

Some connections to a Claude directory listing, such as older ones, don't use the OAuth client entered in the developer portal. They use a client that an admin in the user's organization entered, or one that Anthropic set up for the URL, if either exists. Otherwise they rely on the server's own registration: Dynamic Client Registration (DCR), which needs a `registration_endpoint`, or a Client ID Metadata Document (CIMD).

If there's no organization or Anthropic client and the server supports neither DCR nor CIMD, sign-in fails for those connections. Removing the endpoint without supporting CIMD would put Rafael's server in that position.